An administrator allowing plugin marketplaces in Claude Code has three ways to match them. Exact matching is what most source types use. Regex matching is available through `hostPattern` and `pathPattern`. An owner wildcard such as `acme-corp/*`, which needs v2.1.223 or later, works in `github` entries. The full set of types is `github`, `git`, `url`, `file`, `directory`, `skills-dir`, and the two pattern types, and entries of these kinds make up the managed `strictKnownMarketplaces` array.